**Worked example: paging through model-family rate limits on the Claude API**

An administrator wants to read the Messages API rate limits for the organization's model families, five at a time. The starting point is the unfiltered call to the List Organization Rate Limits endpoint, authenticated with a bearer API key. It includes the `anthropic-version` header, which is optional.

```bash
curl https://api.anthropic.com/v1/organizations/rate_limits \
    -H 'anthropic-version: 2026-10-21' \
    -H "Authorization: Bearer $ANTHROPIC_API_KEY"
```

With no `limit`, this returns all entries in one page, and `next_page` is `null`.

Two query parameters shape the result. `group_type=model_group` keeps only model families; the other accepted values are `batch`, `files`, `skills`, `token_count` and `web_search`. `limit=5` caps the page at five items, inside the permitted range of 1 to 1000.

```bash
curl "https://api.anthropic.com/v1/organizations/rate_limits?group_type=model_group&limit=5" \
    -H 'anthropic-version: 2026-10-21' \
    -H "Authorization: Bearer $ANTHROPIC_API_KEY"
```

Suppose more than five entries match. The response's `next_page` then holds a cursor string. The administrator stores it in `NEXT_PAGE` without interpreting it, since it is opaque, and passes it under the name `page`:

```bash
curl -G https://api.anthropic.com/v1/organizations/rate_limits \
    -d group_type=model_group \
    -d limit=5 \
    --data-urlencode "page=$NEXT_PAGE" \
    -H 'anthropic-version: 2026-10-21' \
    -H "Authorization: Bearer $ANTHROPIC_API_KEY"
```

The names differ on each side: the response field is `next_page` and the request parameter is `page`. The administrator repeats this step with each new cursor and stops when `next_page` comes back as `null`, which means that no entries remain.